The "Clear history" button in a tabletop-game campaign generator only wipes rows from the app's own database. Its developer figured that was enough, since the agent, which brainstorms with players while large maps generate, has long finished those jobs.

That agent uses async tools in Claude Managed Agents (beta), which let it reply while tool calls run. Managed Agents sessions are stateful resources, and their transcripts persist until you delete them. Finishing the work or removing local rows doesn't remove a transcript from Claude Platform. For the button to clear everything, the app also has to delete the transcripts there.

The developer shouldn't expect zero data retention (ZDR) to do this job. Async tools are not eligible for ZDR unless the setup is self-hosted Managed Agents under Legacy ZDR. These terms apply to `/v1/agents`, `/v1/sessions`, and `/v1/environments`.